Did our own cleanup script disconnect this client, or did they leave? A developer at a grant-writing tool for nonprofits needs the answer after one charity's link ended unexpectedly.

Claude Platform OAuth linked billing (beta) records both the time and the cause. Calling `GET /v1/user_profiles/{id}` with `oauth_app_id` and the `user-profiles-search-2026-08-30` beta header returns two extra fields for a profile whose `connection_status.type` is `disconnected`. `last_revoked_at` gives the moment the last connection ended, and `last_revoked_reason.type` gives the reason. A value of `revoked_by_app_owner` means the app owner's organization or back end unlinked the customer, which would point to the developer's side. A value of `revoked_by_admin` means someone in the charity's organization with the Admin or Billing role unlinked the app. These two reasons are only examples, so the code should tolerate other values.